**The session ID on a work item as a lookup key**

The session ID carried by a claimed work item connects a sandbox launch to the right files in Claude Managed Agents (beta). A work item is what gets claimed from a self-hosted environment's work queue. A spawn script or `--on-work` handler takes the ID from it and substitutes it for `{session_id}` in `GET /v1/sessions/{session_id}`. The retrieved session has a `metadata` field, and the file references passed for that session, an S3 path or commit SHA for example, are found there.